A dispute that touches several intellectual property rights at once gets one separate analysis per right, with no blending between them. Claude is told to establish this at the outset by asking whether the matter concerns trademark, copyright, patent, trade secret or a mix. Whatever the answer, the same intake comes next: is the party senior or accused, which jurisdiction applies, what is the timing, and what exhibits exist. These are the instructions of the infringement-triage skill in Anthropic's ip-legal plugin, part of claude-for-legal.